Before coding starts, a tech lead at an auction house lists what her Windows app must notice during a live video sale: the call beginning and ending, bidders arriving and leaving, cameras and sound changing, typed messages, shared screens and failures. She wants to map each to something concrete.

The Zoom Video SDK for Windows reports such events through callbacks on `IZoomVideoSDKDelegate`, the class an app subclasses to receive them. The partner-built Zoom plugin's guide "SDK Architecture Pattern" (anthropics/knowledge-work-plugins) shows these:

- Session lifecycle: `onSessionJoin` and `onSessionLeave`.
- User events: `onUserJoin`, `onUserLeave` and `onUserVideoStatusChanged`.
- Chat: `onChatNewMessageNotify`, where `msg->getContent()` gives the message text.
- Screen share: `onUserShareStatusChanged`.
- Audio: `onUserAudioStatusChanged`.
- Errors: `onError`.

These are only part of the 80+ callbacks, and the guide says all of them must be implemented, even if empty.